Deleting the install's Application is how Argo CD users finish stopping a Claude Enterprise MCP tunnel stack, since they do not run `helm uninstall`. The equivalent for `kubectl apply` is to delete from the cluster the resources in that install's manifests. Either action is taken once the pods are gone, after the deployment has been scaled to zero and the wait has completed.